A kindergarten teacher dislikes the center directions an AI tool drafted, so she replies "make it better". The new version is different but still too wordy for children who are just learning to read.

Claude Academy's "AI Fluency for K-12 Educators" course recommends a concrete revision prompt in place of "make it better". A revision prompt is the follow-up request sent after reviewing a draft, and a concrete one says exactly what to change. The course's own example matches her problem:

```
shorten the steps in the center directions and add a picture cue for each one
```

The course adds a further step: after submitting the prompt, compare the revision to the original. She places both versions side by side and checks whether the steps are shorter and whether each one now has a picture cue.